**Q: What kind of app actually calls for giving Claude tools?**

Tool use fits applications that need two things at once: AI reasoning and access to current information. Without tools, Claude works like a static knowledge base that holds what it learned in training. Tool use, in which Claude requests outside data and your application retrieves it, turns Claude into a dynamic assistant that can work with live data and external systems. An app that answers questions about current weather is a simple example, since it needs real-time conditions from a weather API and Claude's reasoning to respond to the user's question.